An Enterprise administrator at an agricultural research firm already had Claude's processing kept within the United States for the company's other Claude apps. When the plant scientists adopted the Claude Science desktop app, he wondered whether their requests could be treated the same way.

They can, through US-only inference. Inference is the step in which the model computes its response, and this control runs it in the United States for Claude Science requests, just as it does for the organization's other Claude apps. The condition is the plan: US-only inference is for usage-based Enterprise plans. Anthropic's support article "Enable US-only inference for your organization" covers turning it on.

Enterprise access to the standalone Claude Science app ended on January 8, 2027 (December 16, 2026 for other plans), and Claude Science is now in Claude.